# Four inputs, four destinations: Claude Code Action v0.x compared with v1.0

The inputs deprecated in v1.0 of Claude Code Action (`anthropics/claude-code-action`) do not all move to the same place. These four each end up somewhere different.

| v0.x input | v1.0 location |
| --- | --- |
| `override_prompt` | `prompt` input |
| `claude_env` | `settings` input, in an `env` object |
| `mcp_config` | `--mcp-config` flag in `claude_args` |
| `timeout_minutes` | job-level `timeout-minutes` |

**Prompt templates.** An `override_prompt` relied on template variables such as `$PR_NUMBER`, `$REPOSITORY` and `$CHANGED_FILES`. Its replacement, `prompt`, uses GitHub context variables such as `${{ github.repository }}` and `${{ github.event.pull_request.number }}`.

**Environment variables.** The `claude_env` input took lines such as `NODE_ENV: test` and `CI: true`. In v1.0 the same values are JSON inside `settings`, where `true` is written as the string `"true"`.

**MCP servers.** Custom server definitions become a Claude Code CLI argument in `claude_args`. The value is either inline JSON or a file path.

**Timeouts.** This setting leaves the action's `with:` block altogether. GitHub Actions has its own `timeout-minutes` setting, spelled with a hyphen, which sits on the job beside `runs-on`.

A v1.0 job that uses all four destinations looks like this:

```yaml
jobs:
  claude-task:
    runs-on: ubuntu-latest
    timeout-minutes: 30
    steps:
      - uses: anthropics/claude-code-action@v1
        with:
          anthropic_api_key: ${{ secrets.ANTHROPIC_API_KEY }}
          prompt: |
            REPO: ${{ github.repository }}
            PR NUMBER: ${{ github.event.pull_request.number }}

            Review this PR for security issues
          settings: |
            {
              "env": {
                "NODE_ENV": "test",
                "CI": "true"
              }
            }
          claude_args: |
            --mcp-config /path/to/mcp-config.json
```